Looking back at past chats, files, or session transcripts is an after-the-fact task, and so is exporting them. It differs from the live allow-or-deny screening that Inference hooks perform before the model runs. When a security, legal, or compliance team in a Claude Enterprise organization asks what took place, the tool that answers is the Compliance API, which the team calls to retrieve those records.